Someone whose work lives in spreadsheets, slide decks, documents and email may want Claude to make edits right where the content sits and to carry context from one document to another. The offering built for that is Claude for Microsoft 365. It appears as a sidebar in Excel, in PowerPoint, in Word and in Outlook, so Claude is available within each of those applications.